A fully deferred client toolset is a `computer_toolset_20260801` or `browser_toolset_20260801` entry whose enabled members all use `defer_loading`. In the Claude Messages API it brings two obligations. Declare a tool search tool that isn't itself deferred in the same request, because nothing else can surface the toolset. Keep `cache_control` off the toolset entry and put that breakpoint on a non-deferred tool, because deferred definitions are not part of the cached prefix.